**Q: We have SDK workers in three languages, built at different times, and want to stop shipping the environment key into sandboxes. Which ones need upgrading first?**

Compare each image with these minimums. In a self-hosted Claude Managed Agents (beta) sandbox, an SDK worker can run on the work item's secret alone, meaning the per-session credential and no environment key, from these versions onward:

- Python SDK 1.5.0
- TypeScript SDK 0.125.0
- Go SDK 1.72.0

An older worker in that setup exits with an error and runs no tool calls. The error names the environment key, but upgrading is the fix. The key gives access to every session in the environment, and the agent's commands can read the worker's environment variables.